The key policy of a customer-managed encryption key (CMEK) on Claude Platform on AWS has to grant access to the service principal `aws-external-anthropic.amazonaws.com`. Registration doesn't reveal a mistake in that policy. No separate validation step exists either. The key is validated implicitly when it is attached to a workspace, because the attach call performs an encrypt/decrypt round, and that is when a policy problem surfaces.